**Calling a file that belongs to an npm package from a plugin**

When a hook, skill line, or script in a Claude directory plugin needs a file from an npm package, it has two accepted routes. One is `npx -y <package>@1.2.3`, with the version matching the one in `package-lock.json`. The other is a copy of that file placed in the plugin itself. The route to avoid, because the Claude plugin directory's scan refuses it in new plugins and in updates that add it for organizations with Verified status, is a command that names a file inside the plugin's `node_modules`.